# Decision Guide: Where to Look for MCP Skills Extension Information

The Skills extension (`io.modelcontextprotocol/skills`) is the official Model Context Protocol (MCP) extension for agent skills, meaning structured instructions for agent workflows. The Skills Over MCP Working Group maintains it. Its material is spread across a few places, and the right one depends on the question.

**You need the official specification.** Open `specification/beta/skills.mdx` in the GitHub repository `modelcontextprotocol/ext-skills`. An overview is also available on the MCP website.

**You want to see implementations.** The same `ext-skills` repository holds the Working Group's documents alongside the specification, including `docs/implementations.md`.

**You want the record of changes to the extension.** Read the decision log at `docs/decisions.md`. Archived design work sits under `docs/archive`.

**You want to know who owns a task, or how far along it is.** Go to the issues of `modelcontextprotocol/ext-skills`. Proposals, implementation work and coordination are tracked there, with links to SDK or client issues where the implementation lives. The group's charter won't answer this question, since owners, progress and priorities are maintained in the issues instead.

**You want to know what a meeting covered.** Meeting notes are in a different repository. Open the GitHub Discussions of `modelcontextprotocol/modelcontextprotocol` and choose the category "Meeting Notes — Skills Over MCP WG".

**You want the group's chat.** Use the `#skills-over-mcp-wg` channel on Discord.